**`RecordingStatus` (Zoom Video SDK for Linux)**

`RecordingStatus` is a C++ enum of the Zoom Video SDK for Linux that names the status of a recording. According to the Linux API reference in the Zoom plugin of Anthropic's knowledge-work-plugins repository, it has five values, each with the prefix `Recording_`. In declaration order they are `Recording_Start`, `Recording_Stop`, `Recording_Pause`, `Recording_Connecting` and `Recording_DiskFull`.

```cpp
enum RecordingStatus {
    Recording_Start,
    Recording_Stop,
    Recording_Pause,
    Recording_Connecting,
    Recording_DiskFull
};
```